A generic signature-rejection error on a cURL call to Claude Platform on AWS won't say which part is wrong. Two mismatches produce it: a signing region that differs from the endpoint URL's region, and a service name other than `aws-external-anthropic`. Both are set in the `--aws-sigv4` value, whose format is `aws:amz:<region>:<service>`. The host `aws-external-anthropic.us-east-2.api.aws` pairs with this option:

```bash
--aws-sigv4 "aws:amz:us-east-2:aws-external-anthropic"
```